Setting `display` inside the thinking configuration makes Claude Sonnet 5.6 put text in its `thinking` blocks, which otherwise carry only a signature. The field is `display_` in Ruby and `Display` in C# and Go. With `"summarized"`, the Messages API returns summaries of the reasoning along with the progress updates that the model writes between tool calls. With `"updates"`, it returns only a summary of each progress update, and the request must include the `thinking-display-updates-2026-08-18` beta header.

```json
"thinking": { "type": "adaptive", "display": "summarized" }
```